**What stops a hijacked tool call in my self-hosted Claude Managed Agents sandbox from phoning out to some random server?**

Only the network rules you set. In a self-hosted sandbox for Claude Managed Agents (beta), your VPC and your firewall rules decide what the sandbox can reach. If you put no limits on egress, meaning outbound traffic, a compromised tool execution can connect to arbitrary external hosts.

The fix is to work out which endpoints your tools actually need and permit outbound traffic to those alone. Network egress control is one of the responsibilities that moves to you when you self-host.